Following a link from a colleague, the admin of an urgent-care check-in kiosk product types `platform.claude.com/data-controls/privacy` into a browser and lands on a Claude Console page that looks different from the one described. He assumes the link is stale and starts drafting a support ticket.

No ticket is needed yet. He is looking for the **HIPAA compliance** card, where eligible organizations enable HIPAA readiness, the Claude API arrangement for protected health information. If that address opens a different page, the card is on the page that opened. If the page has a dropdown menu at the top and the card isn't showing, he should select **Organization** from that menu.

The card appears for organization admins with the HIPAA management permission. Before using it, he should know that enablement is permanent and applies to the whole organization.